Marcus has a client meeting in an hour. He wants a quick summary of the household's alternative investments and the details of one fund it holds. The file `ask-caisey.md` in Anthropic's Claude for Financial Advisors plugin has a template for each need, both addressed to CAISey, CAIS's assistant. The held-away check before a meeting asks how many alternative investment positions the household holds, the total estimated value with the as-of date of each figure, and whether any capital calls are upcoming, with amount and due date. The single-position template asks about a named fund: the account, share class, commitment, called to date, unfunded commitment and NAV, each with its as-of date. Both end with "Please name the household you are answering about, and if more than one household matches, list them instead of answering."